The `<use_creative_backgrounds>` block of `FRONTEND_AESTHETICS_GUIDE.md`, a Claude prompt guide in Anthropic's archived `riv2025-long-horizon-coding-agent-demo` repository, pairs background patterns with four design contexts:

- Retro/Gaming: animated grids, scan lines, neon glows
- Tech/Cyber: circuit patterns, data streams, matrix effects
- Nature/Organic: particle effects, flowing shapes
- Minimal: subtle gradients, breathing effects

The list appears under the heading "Match patterns to context".